Separating polling from tool execution is what per-session isolation takes on a self-hosted Claude Managed Agents environment. The always-on loop, `EnvironmentWorker.run()`, keeps both in one process. To split them, write a small orchestrator that only receives `work` items and, for each one, launches a new container carrying injected variables such as `ANTHROPIC_WORK_ID` and `ANTHROPIC_SESSION_ID`. The tools then run inside that container. The component the orchestrator iterates is the mid-level work poller, reached in Python as `client.beta.environments.work.poller(...)`.